**Dropping the last word before resuming a Claude stream**

Dropping the last word is a technique for resuming an interrupted Claude Messages API stream without guessing about spaces. The app removes the final word of its saved text before sending the resume request, so that the text ends on a whole word. At join time, it restores the space that followed that whole word, unless the resumed text opens with a space or punctuation. The technique suits languages that put spaces between words. Resuming by sending saved text applies to text only, on Claude 4.6 and later models.